sre_incident_responder is an applied cookbook for Claude Managed Agents that follows an incident from alert to merge. A pager alert arrives, the agent investigates, it opens a pull request (PR), it pauses for human approval, and then the PR is merged. The primitives demonstrated are event-triggered sessions started by a webhook, custom tools, human-in-the-loop gating and Skills. The launch-your-agent example bank recommends it as a reference for ops and on-call agents and for any "act, then wait for approval" flow.